**Q: What do you actually get back from letting agents read so much of the company's internal material?**

Anthropic lists three payoffs in "Building effective human-agent teams" (June 24, 2026). First, agents that can read decisions from team meetings won't suggest tasks or projects that were deprioritized. Second, agents with access to product specs beyond their own team can recommend patterns that have succeeded for others. Third, because agents read enormous volumes of text far faster than people do, Anthropic says they routinely surface relevant work that humans would otherwise have missed. The company adds that it leans heavily on its agents to stay informed and coordinated in a busy, fast-moving industry.